**Three signs of a healthy cached chat in the Claude Messages API**

A developer has added cache markers to a chatbot and wants evidence that they take effect. Three things should hold on each request. The conversation up to the previous turn is counted as read from the cache, the newly added assistant and user turns are counted as written to it, and only a minimal remainder is counted as ordinary input. Those counts are `cache_read_input_tokens`, `cache_creation_input_tokens` and `input_tokens`, found in the response's `usage`. The Python SDK displays them for prompt caching checks with one line:

```python
print(response.usage.model_dump_json())
```